# Questions on typing in the run1-toml rulebook

These answers describe examples/run1-toml/RULEBOOK.md in anthropics/code-migration-kit-with-claude-code, which governed the port of Python's toml 0.10.2 to TypeScript.

**Does the compiler run while agents translate?**
Yes. Under the "CHEAP-REFEREE VARIANT", tsc runs in strict mode inside the loop, and the rulebook says "A draft that does not typecheck is not done." The variant replaces "don't run the compiler" and is recorded as a documented Step 4 dissolution for cheap typecheckers.

**Can `any` be used to satisfy tsc?**
It is banned. Agents use `unknown` with narrowing, and each exception must carry a TODO(port): justification on the same line.

**What does the code target?**
The target is ES2022 modules with a strict tsconfig committed at the repo root. Runtime dependencies are zero, matching the Python package, so only the Node standard library is available.

**Who decides whether a value is nullable or a union?**
The translating agent does not decide; it looks the contract up in migration/inventory.tsv. When a site is missing there, the rulebook calls it an inventory bug. The agent flags it, applies the most conservative type, adds TODO(port) and keeps moving.

**Which type holds dates and times?**
Python's datetime, date, time and TomlTz map to the TomlDateTime, TomlDate and TomlTime classes in tz.ts. These keep the components along with the raw offset string and use toISOString() for output. JS Date must not serve as the data model, because of its mutability and millisecond precision loss.